**Q: MCP Tunnels already encrypts everything, so we can leave authentication off on our internal MCP servers, right?**

That's a mistake. In MCP Tunnels (private beta), the tunnel and TLS layers protect the transport only. If they are ever compromised, OAuth at the application layer still prevents unauthorized tool invocation, so configure every MCP server behind the tunnel to require OAuth authentication as described in the MCP spec. Under the shared responsibility model, this configuration belongs to your organization.

Enable single sign-on (SSO) for your claude.ai organization as well. Tunnel tokens are generated from the claude.ai Console, and when SSO is enforced, your identity provider's session controls govern admin sessions.